**Agent SDK: do extra directories load their skills, or is that CLI-only?**

They load. The Agent SDK adds directories through `additionalDirectories` in TypeScript and `add_dirs` in Python, and it passes those directories to Claude Code as `--add-dir`. A directory added through the SDK therefore behaves like one added with that flag: Claude Code loads its `.claude/skills/`, `.claude/commands/` and `.claude/agents/` folders.

The conditions carry over as well. The loads depend on the `project` setting source, which is on by default, and a `strictPluginOnlyCustomization` policy, bare mode, and `--safe-mode` each restrict them further.